**Q: Before I sit down with our admin, what will the form ask for when we register an app for Sign in with Claude?**

Open the OAuth apps page in the Claude Console and click **Create**. For signing in with Claude (beta), the form takes four values:

- **App name:** what users see when approving a sign-in.
- **What the app can do:** only **Sign in with Claude for individuals**.
- **Authentication mode:** your client type, confidential or public.
- **Redirect URI:** where the browser returns after sign-in, an address in your product or on your connector's authorization server.

There is also a checkbox for the Linked Identity Terms, the terms for signing in with Claude. Selecting it accepts them on behalf of your organization, and it is required.